**A Claude Code session shows as waiting in my dashboard. How do I tell what it's waiting for?**

Read the `waitingFor` field in the output of `claude agents --json`. It's present when the entry's `status` is `waiting`, and it names what is blocking the session:

- `permission prompt`: the session needs an approval.
- `input needed`: Claude asked a question, or an MCP server requested input.
- `sandbox request`
- `worker request`
- `dialog open`

Because `status` exists only while the session's process is alive, a session without a live process has no `waitingFor` to read. This command comes with agent view, Claude Code's research-preview feature for managing background sessions.